A creative director at an advertising agency notices that much of her team's work in Claude happens in one-off conversations that were never placed inside a project. She would like those labeled with the agency's job codes too, so that they can be viewed alongside project work.

In Claude Enterprise, the Project tags feature allows for this despite its name. Project tags, available to eligible Enterprise organizations, attaches a code the organization already uses to work in Claude and shows most of the spend by tag. An Owner can also let people tag chats and sessions outside projects.

That permission is an Owner's to grant. The director's next move is to ask an Owner of the agency's organization to allow tagging for chats and sessions outside projects.